Before running a bake-off between Claude models, a developer of a screenplay-feedback tool wants every candidate reachable with routing across all available AWS regions and no regional surcharge. The tool uses Claude in Amazon Bedrock on `bedrock-mantle`.

That describes the global endpoint, which has no pricing premium. It is available for ten models:

- Claude Fable 5.1 and Claude Fable 5
- Claude Opus 5.5, Claude Opus 5, Claude Opus 4.8 and Claude Opus 4.7
- Claude Sonnet 5.5 and Claude Sonnet 5
- Claude Haiku 5.5 and Claude Haiku 4.5

Claude Mythos 5.1 and Claude Mythos 5 are not on that list. Access is a separate matter: Opus 5.5, Opus 5, Sonnet 5.5 and Haiku 5.5 are not among the models named as open to all Bedrock customers, so check their criteria under model access in the AWS console.